**Q: I sent my tool's output back to Claude. How do I know the exchange is finished, and where's the text to show my user?**

Check `stop_reason` on the follow-up response. In a single-turn tool exchange on the Claude Messages API (one tool call, one result), Claude takes the `tool_result` block you sent and writes a final natural-language answer, and `stop_reason` becomes `"end_turn"`. The answer is in a content block of type `text`. In the Anthropic Python SDK, with `followup` as the second response:

```python
print(f"stop_reason: {followup.stop_reason}")
final_text = next(block for block in followup.content if block.type == "text")
print(final_text.text)
```

For a calendar-scheduling example on `claude-opus-5-6`, the expected text is like "I've scheduled your 30-minute sync with Alice and Bob for Monday, March 30 at 10am."